A freelance web developer has taken on a bakery client who wants to watch how the shop's site places in search results for a handful of phrases over time. The developer wants to know whether Claude has a plugin with tools for setting up that kind of monitoring, including a way to check the cost.

The OpenSEO plugin for Claude, listed in the Claude marketplace, includes a `create_project` tool and three tools for rank tracking, meaning following a site's search positions for chosen keywords:

- `create_rank_tracker`
- `add_rank_tracking_keywords`
- `estimate_rank_tracker_cost`

Going by the names, OpenSEO has one tool to create a tracker, one to add keywords to rank tracking, and one to estimate a tracker's cost. With `create_project` added, those four tools are the ones that match the bakery job.